Ending a customer's link doesn't require having their token on hand in Claude Platform OAuth (beta). You can send a `user_profile_id`, the ID of the record in your organization that stands for that customer, or a stored `connection_id`. Both go to the revocation endpoint, which is built on RFC 7009, the token revocation standard. When a profile has too many connections for one request, the endpoint returns `invalid_request` and might have ended only some; end the rest with each `connection_id`.